A developer used to `new Client()` for the Claude API may try the same pattern for Google Vertex AI and find that it fails. In the Anthropic PHP SDK the Vertex class cannot be instantiated directly because its constructor is private. The fix is to run `composer require google/auth`, import the `Anthropic\Vertex` namespace, and pass a region and project ID to the factory method `Vertex\Client::fromEnvironment`:

```php
use Anthropic\Vertex;

$client = Vertex\Client::fromEnvironment(region: 'global', projectId: 'my-project-id');
```